**Rainbow-colored text in the Claude Code prompt**

A word turning rainbow-colored in the Claude Code terminal prompt is the `ultrathink` keyword signaling that it can raise the current turn to `xhigh`, the effort level for deeper reasoning at higher token spend. The terminal gained this ability in v2.1.311. From v2.1.316, the effort boost works in VS Code's chat box as well, where the rainbow coloring also appears, and in local sessions in the desktop app's Code tab.